**Lost my copy of a client secret. Can I pull it back out of the Managed Agents vault through the API?**

No. The secret fields you supply to a Claude Managed Agents vault credential are write-only: you can send them in, but API responses never return them. That holds for all five secret fields: `token`, `access_token`, `refresh_token`, `client_secret` and `secret_value`. A vault stores credentials so that Anthropic can apply them on your behalf, for instance by injecting a token into an MCP server connection, and it can't serve as a place to look a value up later. Your `client_secret` will have to come from somewhere other than the vault.